A student can hand work to AI and let it do the job, or can keep doing the work and use AI as a partner that improves it. Moving from the tool-like arrangement to the partnership is the stated aim of a Claude Academy course. Its name is AI Fluency for Students, and it presents this aim in its welcome lesson.